Basic Docs, a Claude marketplace plugin for filling out government forms, is described in its listing as "Free, no account." The listing also makes two statements about what happens to a person's data. Answers stay in the link that Claude provides for checking, signing and downloading the PDF, and a PDF that the person sends is deleted after 24 hours.